Second Chance is a program of the education nonprofit Pratham for young women who dropped out of school. It helps them prepare for India's 10th-grade board exam, a credential required for many jobs, and it serves women who have no access to trained subject-matter instructors. Nishant Baghel, Pratham's Director of Technology Innovations, described its bottleneck this way: "These women didn't get a chance to practice the exam enough times because we didn't have enough people to grade all those answers."